An upgrade from Claude Pro to Claude Max takes effect immediately. As soon as the Pro subscriber selects "Upgrade to Max," picks the 5x or 20x usage tier and confirms, the Pro plan becomes a Max plan. The change is not held back until the current Pro billing period ends.